`path` and `content` are the two body parameters of the Claude API's beta Create a Memory endpoint, `POST /v1/memory_stores/{memory_store_id}/memories`. The `path` string says where the new memory lives in the memory store, for example `/projects/foo/notes.md`. The `content` parameter, typed as string or null, carries the memory's UTF-8 text. An empty string, `""`, is a valid `content` value and creates an empty memory.

```json
{
  "content": "content",
  "path": "/projects/foo/notes.md"
}
```